**Q: How do I run Apollo's lead lookup in Claude Code? What can I type after it?**

The Apollo plugin's enrich-lead skill is user-invocable, so you run it yourself as `/apollo:enrich-lead` followed by an identifier. Its argument hint reads "[name, company, LinkedIn URL, or email]". The skill's own examples show five forms of input:

```
/apollo:enrich-lead Tim Zheng at Apollo
/apollo:enrich-lead https://www.linkedin.com/in/timzheng
/apollo:enrich-lead sarah@stripe.com
/apollo:enrich-lead Jane Smith, VP Engineering, Notion
/apollo:enrich-lead CEO of Figma
```

In order, these are a name at a company, a LinkedIn profile URL, an email address, a name with title and company, and just a title and company with no name at all.